Attaching a memory store to a session requires the store's unique identifier, a string shaped like `memstore_...`. In a Terraform configuration that uses the Anthropic Terraform provider, you can look it up by listing stores with the `anthropic_beta_memory_stores` data source. Every entry in its `items` list exposes the identifier as the `id` attribute.

```hcl
data "anthropic_beta_memory_stores" "stores" {}

output "first_store_id" {
  value = data.anthropic_beta_memory_stores.stores.items[0].id
}
```